**Why MLX fails and PyTorch uses the CPU in Claude Science on a Mac**

If MLX doesn't work in a Claude Science analysis on an Apple silicon Mac, or PyTorch is using the CPU, check whether GPU access is still off, because sandboxed code has no access to the Mac's GPU by default. Enabling it removes a protection, since code with the GPU on can escape the sandbox and act with all of your abilities on that Mac. Where an admin requires a sandbox for Claude Code, GPU access can't be turned on at all.